**`--control-fd` and file access on Windows**

On Windows, the Anthropic Sandbox Runtime (`srt`) compares each line received through `--control-fd`, its channel for config updates during a run, with the config applied at startup. The file-access set is `filesystem.*` together with `credentials.files`. If a line's set differs, srt says so only under `SRT_DEBUG`, and the startup set stays in force because the ACL grant is session-wide. The rest of the line is still applied.